Remove Federation Rule Workspace is the beta Claude API operation that removes a workspace from a federation rule. It uses `DELETE`, and its path holds two IDs, one for the rule and one for the workspace:

```
DELETE /v1/organizations/federation_rules/{federation_rule_id}/workspaces/{workspace_id}
```

The call requires an OAuth access token with the `org:admin` scope. Admin API keys are not accepted.